A founder building a tutoring app wants everything Anthropic's developer platform offers, not a reduced set of features. Her small team already signs in to cloud services and pays for them through AWS, and she does not want a second login system and a second bill.

Claude Platform on AWS is the Claude API option that addresses this. Anthropic says it gives access to the full Claude Platform with AWS-native authentication and billing, so sign-in and payment go through AWS. It also lists dual commitment retirement among the option's terms, and says charges count against the customer's AWS commitment. On features, Anthropic describes it as the native Claude experience with the full suite of Claude models and capabilities on AWS. Anthropic's Claude on AWS page links to a getting-started path and API docs for it.